Four dollars spread over one million tokens leaves 0.000004 dollars per token. That arithmetic explains the expression `countResponse.input_tokens * 0.000004` in TypeScript code for the Claude API, where `countResponse` is the object returned by `client.messages.countTokens`. A count of 3,125 input tokens, for instance, converts to an estimated $0.0125. The rate of $4 per 1M input tokens is the price of `claude-opus-5-6`, so the expression is the input cost estimate for that particular model.

```typescript
// claude-opus-5-6: $4 per 1M input tokens
const estimatedInputCost = countResponse.input_tokens * 0.000004;
```